**Five edits and no idea which one broke it**

Over a week, a podcast producer rewrote her show notes instructions for Claude several times without trying them. Now the notes come out in the wrong order, and she can't tell which change caused it.

Her instructions are a custom skill: a folder with a `SKILL.md` file that Claude loads when a task matches the skill's description. The practice that fits is to test after each change, which means running the skill on a real request after each significant edit. For her, a real request is an actual episode outline.

In claude.ai or the Claude desktop app, she sends a prompt that should trigger the skill and reviews Claude's thinking to confirm that it loads. In Claude Code, she can copy the folder into `~/.claude/skills/` and type `/my-skill`, using her skill's name, to run it directly.